A graduate student asked an AI system to condense a long report and got a polished summary in seconds. Encouraged, he asked for supporting references and later found that one citation didn't exist. How could the same tool do both?

The Claude Academy course "AI capabilities and limitations" explains this under Next Token Prediction. A large language model builds every answer one token at a time by predicting what should come next. That mechanism makes it excellent on well-worn paths such as summarizing or reformatting. It also lets the model produce things that sound true and aren't, including a confidently invented citation. The two lessons on this property teach where fabrication concentrates and how to recognize when a task is pushing into territory where prediction alone isn't enough.